**Q: Which key type and size does self-hosted Claude Managed Agents use to sign agent identity tokens? Also, we have Google Cloud KMS. Any use here?**

The setup creates a 2048-bit RSA key. From the top of the extracted archive, make a directory with mode 700 and generate the key in it:

```bash
mkdir -m 700 agent-identity
openssl genpkey -algorithm RSA -pkeyopt rsa_keygen_bits:2048 -out agent-identity/signing-key.pem
```

Repeating key creation and publishing later can overwrite the key and publish another, and the MCP servers or gateways that check the tokens then refuse them.

Google Cloud KMS is useful if you want the private key kept out of files. The `kms_key` setting works with AWS KMS or Google Cloud KMS, and the `key_secret` setting uses your secret manager.